A physics graduate student has logged in to the lab's server with the same DSA key for years. Claude Desktop reports a key exchange problem in his SSH session, and he plans to update OpenSSH on the server tonight to add a method that Desktop accepts.

The order matters. An updated server can refuse DSA keys, so he should add an ECDSA key before the update. He creates one and loads it into the SSH agent, using PowerShell if he is on Windows:

```bash
ssh-keygen -t ecdsa -b 384
ssh-add
```

He accepts the default file name, and if asked to overwrite a file, he enters `n` and uses the existing `id_ecdsa`. He adds the line in `id_ecdsa.pub` to the account's `authorized_keys` file on the server, then runs `ssh <host>`. Getting in without the account's password shows that the key works. The DSA key stays where it is, including in the agent.